**How do I create an environment and its key on my own Managed Agents server, and will the tool run on my laptop?**

Use the admin CLI, `cma-server-admin`. In self-hosted Claude Managed Agents, this tool creates environments along with their environment keys. An environment key is the credential held by workers that poll the server (workers being the programs that run the agent's shell and file tools). It authenticates one environment's work queue and that environment's sessions.

As for your laptop, `cma-server-admin` runs on Linux, both x86-64 and Arm, and on macOS on Apple silicon. An Apple silicon Mac or a Linux machine with either architecture will do.